An agent started by cron has nobody watching it, so its limits must be fixed ahead of time. The Claude Cookbook scheduled repository reviewer, written in Python on the Claude Agent SDK, restricts four things: which tools are available, which of them run without a prompt, how long the agent loop continues, and how much money a run spends. The first pair is governed by `tools` and `allowed_tools`, the second by `max_turns` and `max_budget_usd`. Any misbehavior stays inside those chosen bounds.